**What a session override does to a retired model**

A session override is a model that your code supplies when it creates a Claude Managed Agents (beta) session. If the override names a supported model, it replaces the agent's retired model for that session. If it names a retired model, the request returns a 400 error. During a model migration, code that already overrides the model should be edited to carry the new model and its settings.